Front-end developer Aiko wants Claude connected to her browser in nearly every session, so she wrote a shell alias that tacks a flag onto `claude`. The alias is missing in one of her shells, and she keeps starting sessions without the browser.

Claude Code can do this without the alias. The global config key `claudeInChromeDefaultEnabled`, set to `true`, turns on Chrome integration whenever an interactive CLI session starts, just as passing `--chrome` does. Aiko adds it to `~/.claude.json`:

```json
{
  "claudeInChromeDefaultEnabled": true
}
```

Out of the box the key is unset. In that state Chrome integration is off, and Claude Code can still offer to set it up. Placing the key in `settings.json` has no effect, because Claude Code ignores it there.